**A supervisor can add a rule ten turns into a Claude API conversation. Is appending it to the `system` parameter the right move?**

No. Leave the top-level `system` parameter as it was. Prompt caching is a prefix match, so changing any byte in the cached prefix invalidates everything after that point. On a model that supports mid-conversation system messages, put the supervisor's rule in `messages` as a new `{"role": "system", ...}` entry. The cached prefix is preserved, and the entry carries operator authority.

Support depends on the model, and unsupported models return a 400. Placement is restricted too: the entry can't be `messages[0]`, it must follow a user message (or an `assistant` message ending in server-tool use), and it must either end the list or be followed by an `assistant` turn.